Which models can hand a half-finished, refused answer to another model? A developer of a podcast show-notes service asks this because her configuration file lists several Claude models and she wants one recovery path for all of them.

The feature she needs is Resumable Messages, under which another model might take over a turn that Claude refused. It is in beta on the Claude API and uses the beta header `resumption-2026-10-08`. Each model in her file should appear in this list of supported models:

- claude-fable-5-2, claude-fable-5-1, claude-fable-5
- claude-mythos-5-2, claude-mythos-5-1, claude-mythos-5
- claude-opus-5-6, claude-opus-5-5, claude-opus-5, claude-opus-4-8
- claude-sonnet-5-6, claude-sonnet-5-5, claude-sonnet-5
- claude-haiku-5-5

As a beta feature, it is provided under her agreement with Anthropic, such as the Commercial Terms of Service, and the Beta Services section of the Service Specific Terms.